**Changing fonts in the Claude Code VS Code extension without reloading**

Adjusting the size or family of the font in the Claude Code VS Code extension stopped needing a reload on November 6, 2025. With version 2.0.35, an edit showed up at once and reached the whole of the extension's interface. The two settings that the extension followed for this were `chat.fontFamily` and `chat.fontSize`.